`DELETE /api/v2/pages/{id}` moves a Confluence Cloud page to the trash, which makes it a soft delete. The confluence-api skill in Anthropic's claude-tag-plugins repository lists two boolean parameters for it. The `purge` parameter makes the deletion permanent and requires admin. The `draft` parameter deletes a draft.

```
DELETE /api/v2/pages/{id}
DELETE /api/v2/pages/{id}?draft=true
```